Status codes 429 and 529 don't always involve Claude running. For requests that use structured outputs, the Claude API can return either error while it compiles the JSON output schema, which is before Claude runs on the request. The remedy for an error at this stage is to retry the request later.